Several different needs share one contact when a company works with Enterprise Frontier Safeguards (EFS) on Claude Models on Google Cloud (Anthropic managed) or Claude Platform on AWS. The company may want the rest of its setup steps, confirmation that it can offer EFS, or coverage for its own team in an internal organization. It may plan an application-wide user profile (ask before creating profiles) or a customer's own bucket and key (ask before the customer creates anything), or want the eligibility list sent as a file. Each goes to its Anthropic account team.